One backend at a freight-quote startup does a bit of everything: it sends ordinary Claude requests, starts agent sessions, writes to agent memory and registers webhooks. The developer is about to grant full access just to stop the denials.

A smaller managed IAM policy on Claude Platform on AWS covers that mix. `AnthropicLimitedAccess` begins with every action in `AnthropicInferenceAccess`, which handles synchronous and batch inference and the `Get*` and `List*` reads. It then adds all Claude Managed Agents actions, for agents, sessions, environments, vaults, memory stores, webhooks and self-hosted environment work.

The policy also includes `AssumeConsole`, the action a principal needs to open the Claude Console, but only under a condition. The AWS Managed Policy Reference entry for `AnthropicLimitedAccess` is the place to check it. Like the other managed policies, this one applies to `Resource: "*"` and is not confined to one workspace.